### Is `ANTHROPIC_API_KEY` the only thing the Go client reads?

*I've always believed Anthropic's SDK looks for exactly one environment variable. A coworker's Go program runs without `ANTHROPIC_API_KEY` set and passes nothing to the constructor. How is it authenticating?*

That variable is one of three sources. When the Anthropic Go client is built with no options, it resolves credentials from the environment using any of these:

- the `ANTHROPIC_API_KEY` variable
- the `ANTHROPIC_AUTH_TOKEN` variable
- a profile created by running `ant auth login` with the Anthropic CLI

```go
client := anthropic.NewClient()
```

Your coworker's program is therefore relying on either the auth token variable or a CLI login profile. This argument-free constructor is the preferred form for local development, including Claude Managed Agents work, because no key has to be written into the code.